**Chat clients for async tools sessions: two separate readers**

A chat client for a Claude Managed Agents session with async tools needs two independent readers. One is the loop over the event stream. The other, outside that loop, reads what the user types and passes each message on at once with `events.send` (`client.beta.sessions.events.send` in Python). Open tool calls are no reason to delay a message, because with async tools the agent can keep working and answer messages while calls run.